**What does `console.url` have to do with email? I'm setting up SMTP on self-hosted Claude Managed Agents and was about to skip it.**

It supplies the link in the alerts. `console.url` (environment variable `CMA_CONSOLE__URL`) is the address where people open the console on your server, and the risk detection emails point to it. The setting has no default, so skipping it leaves you with alerts that carry no link.

```yaml
console:
  url: https://cma.example.com
```

It isn't one of the three required email settings (`mail.host`, `mail.from` and `mail.recipients`). If your settings file has a `console` section already, add `url` inside it, because the server doesn't start when the file has two `console` sections.